**Claude Tag errors when setting up a Slack channel: which ones exist, and how do I tell what channel they refer to?**

The beta Claude Tag organization API defines three Slack channel set-up error detail objects:

- `BetaSlackChannelSetUpEnvironmentNotFoundErrorDetails`, with code `slack_channel_set_up_environment_not_found`
- `BetaSlackChannelSetUpSettingsConflictErrorDetails`, with code `slack_channel_set_up_settings_conflict`
- `BetaSlackChannelSetUpSettingsRefusedErrorDetails`, with code `slack_channel_set_up_settings_refused`

All three include `slack_channel_id`, a string holding the identifier of the channel that the request set up. That identifier starts with `slch_`. In the case of `slack_channel_set_up_settings_refused` (HTTP status 400), the request set the channel up and `settings` was then refused, so the channel stays set up with every setting unset.